Start time decides where a chat's or session's usage is counted when a claude.ai project has both a classic version and an upgraded version in the new projects experience. New work runs in the upgraded project. Anything begun before the upgrade is different, because its usage continues to be attributed to the archived classic project and to the project tags (a beta feature) on that classic project.